An agent that raises matters needing attention, finishes assigned tasks, carries on while the person is away, and checks in before acting on that person's behalf is what Anthropic calls a proactive agent. Anthropic introduced an app that puts Claude in this role, built around the Claude Opus 5.5 model. Those four behaviors are how the company described the app when it announced it under the name Claude Duet.